# Design note: a detail view for vault credentials

We are adding a screen to an internal tool that shows one credential stored in a Claude API vault. Its data comes from the beta Retrieve a Credential endpoint. The layout is based on Anthropic's example 200 response:

```json
{
  "id": "vcrd_011CZkZEMt8gZan2iYPQfSkw",
  "archived_at": null,
  "auth": {
    "mcp_server_url": "https://example-server.modelcontextprotocol.io/sse",
    "type": "static_bearer"
  },
  "created_at": "2026-03-15T10:00:00Z",
  "metadata": {
    "environment": "production"
  },
  "type": "vault_credential",
  "updated_at": "2026-03-15T10:00:00Z",
  "vault_id": "vlt_011CZkZDLs7fYzm1hXNPeRjv",
  "display_name": "Example credential"
}
```

**Heading.** The screen's title is `display_name`, which reads "Example credential" above.

**Identifiers.** Beneath the title we show `id` and `vault_id` in full. In the example the credential's ID begins with `vcrd_` and the vault's ID begins with `vlt_`, so truncating from the left would hide a useful cue.

**Two fields named `type`.** The top-level `type` is `"vault_credential"`, while `auth.type` is `"static_bearer"`. The view labels them separately so that nobody mistakes one for the other.

**Metadata.** We render `metadata` as a small table of keys and values. The example would produce one row, with `environment` as the key and `production` as the value.

**Dates.** The fields `created_at`, `updated_at` and `archived_at` form one group. Since `archived_at` is `null` in the example, the component must handle a null value.

**Secrets.** The view has no row for a token, because the Claude API never returns sensitive credential fields in responses.